**Keep cookies: Shared**

**Shared** is the default value of **Keep cookies**, a setting in the menu of the built-in browser pane, for Code sessions in Claude Desktop on third-party (3P) 20.10192.0 or later. A HIPAA-ready organization on the Enterprise Admin Console has a different default. With **Shared**, Code sessions use the same saved sign-ins and cookies as tasks and keep them after the app quits. A user who signed in to a website in a task is also signed in to it in Code, and the other way round.